Back from three weeks of parental leave, Tomás needs to know what was discussed on the weekly calls about sharing agent workflow instructions between servers and clients. He has been asking acquaintances for their private jottings and getting partial accounts.

The Skills Over MCP Working Group publishes its meeting notes, so he does not need secondhand summaries. This is the group that maintains the Skills extension of the Model Context Protocol (MCP). Its notes go to GitHub Discussions in the modelcontextprotocol/modelcontextprotocol repository, under the category "Meeting Notes — Skills Over MCP WG". The address is https://github.com/modelcontextprotocol/modelcontextprotocol/discussions/categories/meeting-notes-skills-over-mcp-wg. Tomás should note that this repository differs from modelcontextprotocol/ext-skills, which holds the specification and the group's documents. For the record of meetings, he opens the Discussions category and reads the sessions he missed.